**Two devices, two different counts**

Lucía is knitting a sweater and taps a row counter on her iPhone Home Screen. She added the same counter to her iPad, which shows a different number, and she wonders what broke.

Nothing broke. The counter is a widget made with Claude for iOS, a beta feature on the Pro, Max, and Ultra plans. Counts, streaks, lists, and anything else she enters are saved on the device where she entered them. They don't sync to another device, and they aren't included in the device's backups. The simplest course for Lucía is to count rows on one device only.

Local saving doesn't mean the entries always stay local. A widget can send them to a site she allowed, to a connected app, or to Claude.